Dispatchers at a bike-share operator chat with an agent that computes van routes for rebalancing stations. The route solver is slow, and they want to keep asking about individual docks while it works. The service is written in Python.

Claude Managed Agents (beta, header `managed-agents-2026-04-01`) offers async tools, which let the agent respond to messages while its tool calls run. With an agent whose model supports async tools, an environment and the latest Python SDK, the session is created like this:

```python
session = client.beta.sessions.create(
    agent=agent.id,
    environment_id=environment.id,
    async_tools={"type": "enabled"},
)
print(session.id, session.async_tools.type)  # sesn_01... enabled
```

Reading `session.async_tools.type` returns `enabled`, which confirms the setting. This call sets no session budget. Async tools can add runtime and token costs, and a budget can't be added later, so any limit belongs in this same request.